A university's research computing lead would like staff to start using Claude without each creating another account, and the campus already pushes settings to its laptops centrally.

Delivering the configuration for Claude Desktop on 3P (the app on a third-party inference provider) through an MDM, or device management, profile fits. It doesn't need an Anthropic account to sign in, and it doesn't need `api.anthropic.com` to get its configuration. Other features can still use that host, so he shouldn't assume the app never contacts it.

The cost is upkeep. Different settings for the physics and history departments mean separate profiles, and each change means pushing an updated profile. Because central IT runs the MDM, he should agree with that team on how quickly it can deploy one.